**No `Main` method, one file, one helper type. Where does the type go?**

*Small Claude API tool in C#, top-level statements.*

Put it at the bottom. A top-level-statement `Program.cs` that uses the Anthropic C# SDK has three layers: `using` statements, then the top-level statements, then any `record`, `class` or `struct` definitions.

```csharp
using System;
using Anthropic;
using Anthropic.Models.Messages;

var client = new AnthropicClient();
var question = new Question("Name three prime numbers.");

var message = await client.Messages.Create(new MessageCreateParams
{
    Model = "claude-opus-5-6",
    MaxTokens = 1024,
    Messages = [ new UserMessageParam { Content = question.Text } ],
});

Console.WriteLine(message);

record Question(string Text);
```

Moving `record Question` above `var client = new AnthropicClient()` stops the file from compiling. The compiler reports CS8803, which says that top-level statements must precede type declarations.